An events company is retiring an old S3 bucket, and Gareth, its IT administrator, wants to remove it from Zoom. It is the only place Zoom is currently set to send the company's recordings.

The company uses Bring Your Own Storage (BYOS), which lets Zoom Video SDK write cloud recordings directly to Amazon S3. The Zoom plugin for Claude explains the rules: multiple storage locations can be added, but only one is the default, and the default is changed through the ellipsis menu. The only storage location cannot be deleted until another has been added.

So Gareth adds the new bucket, makes it the default, and then deletes the old location. The plugin warns that deleting a location permanently removes metadata from the Recordings page, while the S3 files are unaffected.